Priya has just taken over infrastructure for a small logistics company. She wants her configuration files to read the list of places where Anthropic sends event notifications.

The Anthropic Terraform provider covers this with a data source named `anthropic_beta_organization_webhooks`. A data source reads information rather than managing it, and this one returns webhook endpoints in `items`, a read-only Attributes List. Each endpoint is an HTTPS URL that receives deliveries.

```hcl
data "anthropic_beta_organization_webhooks" "all" {
}
```

`terraform init` installs the provider from the Terraform Registry when the configuration uses `source = "anthropics/anthropic"`. That is the only official source address. A provider runs with access to Anthropic credentials, and one installed from any other address could read them. The provider is in public beta, so breaking changes may require Priya to update her configuration later.